THIRD_PARTY_NOTICES.md is the attribution file of Anthropic's anthropics/skills repository on GitHub. Among the license texts it reproduces is the SIL Open Font License (OFL) Version 1.1, which carries the date 26 February 2007. The file gives this license as the one covering the third-party fonts that it lists, a group that includes IBM Plex Mono, JetBrains Mono, Geist Mono, Lora and Work Sans.